**Q: First time self-hosting Claude Managed Agents here. Does the worker set up `/mnt/memory` for me, or is that my job?**

That parent directory is your job. The worker is the process that downloads memory stores into the sandbox, and it places each store under `/mnt/memory`. Before starting it, create the directory and make it writable by the user that the worker runs as:

```bash
sudo mkdir -p /mnt/memory && sudo chown "$USER" /mnt/memory
```

Stop at the parent, since the worker creates each store's own directory. Skip this command on macOS, where the read-only root volume prevents `mkdir` from creating `/mnt` and a separate setup through `/etc/synthetic.conf` is needed. This feature is in beta on the Claude API.